**Q: I thought `multi_file_format=zip` solved the multi-file error for any Artifact, but my Claude Sheet still fails on the Compliance API's version download. What am I doing wrong?**

You're calling the wrong endpoint for that kind of Artifact. A Claude Doc's or a Claude Sheet's version (`artifact_type` `claude_docs` or `claude_sheets`) with more than one file gets `422` with error code `multi_file_unavailable` from `GET /v1/compliance/apps/code/artifacts/{artifact_id}/versions/{version_id}`, with or without `multi_file_format=zip`. Such a version holds only the web page that displays the Doc or the Sheet.

Download the Doc's text or the Sheet's data from the content endpoint instead:

```
GET /v1/compliance/apps/code/artifacts/{artifact_id}/content?multi_file_format=zip
```

That path takes the Artifact ID only, with no version ID.